Impatience sets in at a surf school, where the developer is configuring automated releases for a lesson-briefing plugin and the check on his chosen version has not finished. He asks whether he must wait or may switch.

During the setup of a Plugins API release pipeline, he may move to another version while the content scan is `processing`, but not by uploading the same files. The version he moves to becomes the version he wants served, so he repeats the step **Check the scan of the version you want served** for it.

If he moves by uploading a new version, members can lose the plugin after that upload when it is not pinned yet. Should the new version get the same result, with nothing more to change in the files, he does not upload again and contacts support.